On a ferry operator's crew page, a table shows who is on the dispatch team in Claude Enterprise. After each addition the developer reloads the whole roster, unsure whether the reply to the add contains enough to draw the new row.

It does. The Claude Enterprise Admin API describes a group membership with one object shape:

```json
{
  "type": "rbac_group_member",
  "rbac_group_id": "rbac_group_01UvWxYzAbCdEfGhIjKlMn",
  "user_id": "user_01AbCdEfGhIjKlMnOpQrSt",
  "email": "jane@example.com",
  "created_at": "2026-07-09T18:00:00Z"
}
```

Adding a member with `POST /v1/organizations/rbac_groups/{rbac_group_id}/members` (scope `write:rbac_groups`) returns a single such object. Listing with `GET` on that path (scope `read:rbac_groups`) returns these objects in `data`, oldest first. One rendering function can therefore handle both responses, showing `email` and keeping `user_id` for later actions, with the newest membership placed at the bottom of the table.